Some products sell reliably without being the bestseller or the fastest grower, and a sample brief for a vintage boutique advises keeping such a category in the regular weekly feed rotation while not over-indexing on it. High-waisted denim, called a "solid performer" at 14% of revenue, is the case used. The recommendation is filed under "Hold steady" in the retail boutique example for the content-strategy skill, one of the skills in Anthropic's Small Business plugin.